**Q: How does the portfolio-rebalance-review skill figure out whether Orion or Addepar is actually hooked up?**

It goes by Claude's own tools. The skill, part of Anthropic's Claude for Financial Advisors plugin, treats a system as connected and callable when its tools appear in Claude's tool list or come back from a `ToolSearch` run on that system's own name.

Some sessions offer `ToolSearch`, and in those a system's tools can be held back until the search loads them. The skill therefore tells Claude to search by name for every system the review reads whose tools aren't already listed, the analytics platform included. In a session without `ToolSearch`, nothing is held back, so the tool list is the full set of tools Claude has.